Archiving a shared Claude project on a Team or Enterprise plan leaves its sharing permissions and members in place. All members, permission levels, and project knowledge are preserved, and unarchiving restores everything exactly as it was. Since archiving removes nobody, revoking a person's access requires removing them in the project's sharing settings, which can be done before or after archiving.